**`POST /v1/messages` (Create a Message)**

`POST /v1/messages` is the Create a Message endpoint of Anthropic's Claude API. A caller sends it a structured list of input messages, and those messages can hold text content, image content, or both. The model then generates the next message in the conversation. The endpoint belongs to the Messages API and uses the HTTP method POST.

```
POST /v1/messages
```